Pattern 35 of the math-olympiad plugin's verifier patterns (verifier_patterns.md in anthropics/claude-plugins-official) is called "Count quantifiers before diagonalizing". It applies before a proof sets out to "diagonalize against class C using property P". The verifier asks whether certifying P is an ∃-statement (there exists) or a ∀-statement (for all). To run it, the verifier writes the diagonalization as a formula and counts the quantifier alternations. If describing the witness requires ∀∃, the argument has jumped a level in the hierarchy.